**Seeing why each test case scored as it did**

After evaluating a prompt, you will want to read what the prompt actually produced for each test case, alongside that case's score and reasoning. In Claude Academy's "Claude with Amazon Bedrock" course, an evaluation run with the Python `PromptEvaluator` class gathers those per-case details into a report meant for viewing in your browser. The file it generates is named `output.html`.